A contract-comparison tool streams answers from Claude Opus 5.6 and aborts any request that shows no new text for a while. On hard questions, its idle timer fires while the model is still thinking.

The quiet period is expected. On Claude Opus 5.6 and Claude Sonnet 5.6, thinking summaries don't stream while Claude thinks. A `thinking` block's summary, if the block gets one, arrives after its thinking ends.

A client of the Claude Messages API stream should watch the `thinking_delta` events in the meantime. These are the deltas that carry thinking content, and their `thinking` string can be empty. Count each empty `thinking_delta` as progress so that the client doesn't time out. For the contract tool, that means resetting the idle timer on every such event, and displaying a summary only if one arrives.